Time taken, tool selection accuracy and token consumption, each tracked across scenario sets, were the measures one data integration company used to gauge its AI assistant. They came from an arrangement of three LLMs working together: a judge that verified outcomes, a tester, and a model running the assistant itself. Matillion built this framework to test Maia, its Claude-powered assistant, as Anthropic's case study describes.